**Q: I'm new to the advisor tool. Can I use Claude Fable 5.2 just for giving advice and leave my main model as it is?**

Yes. In the advisor tool (beta), your main model is called the executor, and every executor model accepts Claude Fable 5.2 as its advisor. Set `model` in the advisor tool definition to `claude-fable-5-2` and keep the executor unchanged.

Check two things first. Advice from a Claude Fable 5.2 advisor comes back encrypted, which affects any code of yours that reads the advice text, so review the advisor tool's result variants if you do that. Also, changing the advisor's `model` edits `tools`, so make the switch in new conversations.